**Typing the response for a backlog dashboard**

A front-end developer named Aiko is building a wall display for her game studio's operations room. It should show the state of a Claude environment's job line, and she needs the exact response shape before she defines her data model.

The Claude API's beta Get Queue Statistics endpoint, `GET /v1/environments/{environment_id}/work/stats`, answers with a `BetaSelfHostedWorkQueueStats` object. It has five fields: `type`, which is `"work_queue_stats"`; the numbers `depth` and `pending`; `oldest_queued_at`, a string or null; and `workers_polling`, a number or null. A 200 response has this form, with a placeholder where the timestamp goes:

```json
{
  "depth": 0,
  "oldest_queued_at": "oldest_queued_at",
  "pending": 0,
  "type": "work_queue_stats",
  "workers_polling": 0
}
```

Aiko should declare `oldest_queued_at` and `workers_polling` as nullable so that her display handles an absent value.